**Total beginner here. I don't even have a key for Claude's API yet. Will the Claude Academy API course start at my level, or does it jump past setup?**

It includes setup. The first module of "Building with the Claude API" on Claude Academy is "Accessing Claude with the API". Its opening lessons are about accessing the API, getting an API key and making a request. From there the module continues to multi-turn conversations, system prompts, temperature, response streaming and structured data, in that order. A quiz on accessing Claude with the API finishes the module before the course moves on to prompt evaluation.